A data analyst returns from a month away and cannot remember who she let message her Discord bot or which channels she turned on. She also wants to adjust how its replies are delivered.

The Claude Code Discord plugin from Anthropic's claude-plugins-official repository covers both needs with one skill. Run with no arguments, it prints the current state: the policy, the allowlist, pending pairings and enabled channels.

```
/discord:access
```

To change a config key, she uses `/discord:access set <key> <value>`. Five keys are accepted: `ackReaction`, `replyToMode`, `textChunkLimit`, `chunkMode` and `mentionPatterns`. For example, this sets the emoji the bot reacts with when it receives a message:

```
/discord:access set ackReaction 🔨
```